A retro arcade sold its pinball machine, and a tidy-up agent deleted the machine's repair note from the shared collection. The next day the note is listed again, with a fresh line about a sticky flipper.

A second session was responsible. It ran in a self-hosted sandbox of Claude Managed Agents (beta) with the same memory store attached as `access: "read_write"`, and its agent had changed the local file for that memory since the previous sync. Because a deletion counts as a change, the worker that syncs the store saw a conflict: deleted in the store, changed in the sandbox. In that case the worker creates the memory again from the file, and the deletion in the store is undone.

When a deleted memory reappears, check whether a running sandbox edited its copy before syncing.